**A service account arrives by email**

The network team at a record label hands a developer a login for the outbound gateway and suggests embedding it in the gateway's URL. The developer is using Helm to deploy the link between Claude Enterprise and a release-calendar server.

For an MCP tunnel in Claude Enterprise, a different request to the network team comes first. When the forward proxy requires credentials, the preferred fix is a proxy rule that lets the tunnel stack through without them.

On Helm, the login does not belong in the `HTTPS_PROXY` address, because that value is stored in two places: the pod spec and the Helm history. The entry in `values.yaml` holds the scheme, host and port alone, as here for the setup component:

```yaml
setup:
  extraEnv:
    - {name: HTTPS_PROXY, value: "http://proxy.example.corp:3128"}
```

The tunnel client's entry follows the same rule.